**Restarting a sign-in that timed out**

A user who leaves an Entra ID sign-in unfinished in Claude Desktop on 3P with Microsoft Foundry will see the attempt fail once time runs out: after ten minutes with the browser flow, or after five with either the device-code flow or the broker flow. A new attempt can be started from the app, using the button labeled **Sign in with Microsoft**.